**What should I check before disabling the Compliance API, and where is the switch?**

*Short list, please.*

Use the same **Compliance API** toggle that enables Anthropic's Compliance API. Anything not captured while it's off can't be recovered, so review how each kind of data is affected:

| Data | While off | Back on |
| --- | --- | --- |
| Activity Feed events | New activity isn't recorded; earlier events aren't deleted | Recording resumes from that point |
| Access Transparency events (enrolled organizations) | Recorded but unreadable | Returned by the Activity Feed |
| Local session transcripts (Claude Enterprise) | Content isn't captured | Capture resumes from that point |
| Plugins, connectors, connector requests | Not readable through the Admin API with `read:compliance_org_data` | Readable again |

A Claude Console organization with Enterprise Frontier Safeguards can't turn it off itself.